# Redline granularity in the nda-review skill

A redline is a marked-up copy of a contract that shows the other side which changes are being requested. The nda-review skill, part of Anthropic's commercial-legal plugin in the GitHub repository anthropics/claude-for-legal, treats a redline as "a negotiation artifact, not a rewrite." From that premise it tells Claude to edit at the smallest possible granularity, defaulting to the smallest change that achieves the position recorded in the team's playbook.

The skill explains the rule in terms of what each style of markup communicates. Replacing a clause wholesale says "we threw out your drafting." The skill calls this aggressive, notes that it makes the counterparty re-read the entire clause, and points out that it throws away the parts of their drafting that were acceptable. A surgical redline, which strikes a word, inserts a phrase or restructures a subclause, says "we have specific asks." Such edits are faster to read, to understand and to accept.

To put the principle into practice, the skill ranks edits from small to large. A word is replaced before a phrase, as when "twelve (12)" becomes "twenty-four (24)". A phrase is replaced before a sentence, as when "paid by the Buyer" becomes "paid and payable by the Buyer". A subclause is restructured before the sentence is replaced, for instance by adding "(a)" and "(b)" to split a compound condition. A sentence is replaced before the clause.

The skill also makes an argument about trust. In its view, a client who receives a surgical redline trusts that the reviewer read carefully, whereas a client handed a wholesale replacement wonders whether the reviewer read at all. Its rule of thumb for uncertain cases is "When in doubt, smaller."